Halfway through the month, an engineering director wants one table showing each person on the company's Claude account, the cap that actually applies to them, and how much they have used so far.

The Claude API has a beta endpoint for this report, named List Effective Spend Limits:

```
GET /v1/organizations/spend_limits/effective
```

It lists each member's effective spend limit, meaning the limit in force for that member, together with period-to-date spend. Each per-member row of the effective-limit report is a `BetaSpendSummary` object, so one such object corresponds to one line of the director's table.

This endpoint differs from `GET /v1/organizations/spend_limits`, which lists the organization's spend limits. The director's question is organized by person and includes spending so far, which makes the path ending in `/effective` the one to call.